The auto-mode classifier, which judges permission decisions in Claude Code's auto mode, took over several checks in version 2.1.218 (July 22, 2026). In plan mode with auto, it began judging Bash commands that the static analyzer can't prove read-only, so those no longer prompted. In auto mode, it adjudicated the dangerous-rm, background-`&` and suspicious-Windows-path checks, which no longer opened permission dialogs.